The operations lead of a design studio wants to know what installation setting applies to the Plugins in her company's collection that nobody has configured individually. In the Anthropic Terraform provider (public beta), the `anthropic_beta_plugin_marketplace` data source answers through its read-only `default_installation_preference` attribute. For a plugin marketplace owned by the organization, this is the organization-wide setting given to every Plugin in it that has no setting of its own. The named values are `required`, `auto_install`, `available` and `not_available`, and a value the API does not yet name is returned as stored.

```hcl
data "anthropic_beta_plugin_marketplace" "studio" {
  marketplace_id = var.marketplace_id
}

output "default_preference" {
  value = data.anthropic_beta_plugin_marketplace.studio.default_installation_preference
}
```

If she looks up a member's personal plugin marketplace instead, the attribute is null.